Setting `"oversized_image": "error"` on an embedded image block has the same effect in Claude's token counting endpoint as in the Messages API. The endpoint, `messages/count_tokens`, reports a message's input tokens before it is sent, and it rejects such a block at count time exactly as the Messages API would reject it. Images must be sent as base64 to be counted there at all.